Seeing a working app is often the quickest way to learn how Claude plugs into Apple's Foundation Models framework, and an example that can be run is published for that integration. It is kept in the same place as the package's source code and its tracker for issues. All three are found in the GitHub repository of the beta Swift package Claude for Foundation Models, located at https://github.com/anthropics/ClaudeForFoundationModels.